**Created is not the same as working**

Some time can pass between `workflow_run.created` and the moment a workflow run begins its work in the Claude Managed Agents beta. If the run, an agent-written multi-agent program executing on the server, begins paused, `workflow_run.status_idle` may even be seen earlier than any sign of activity. A separate event marks the real start of work and every resume from a budget pause: `workflow_run.status_running`. Do not count on it after an interrupt, since that kind of resume may go unreported.